`prompt=select_account` and `login_hint` are OpenID Connect parameters, and neither changes which Claude account the Linked billing approval page uses. An app has no way to choose that account. In this Claude API beta, the page itself displays the signed-in account and lets the person switch, for instance from a personal account to a work one. It can also ask a person who is already signed in to sign in again.